A craft brewery tracks fermentation tanks through an MCP server that brewers query from claude.ai over a Claude Enterprise MCP tunnel. Its developer is budgeting for a second site and wants to know what will run out first as more clusters join.

One ceiling concerns certificate authorities (CAs), the issuers behind server certificates. A tunnel has room for two of them at most. Each install, meaning one deployment of the tunnel stack on a cluster or host, adds a CA if it has a setup token. To see how much room remains, the developer should count the installs that have setup tokens, then allow for a future CA replacement, which needs space too.

An added Docker Compose host is different: it doesn't run setup, and it uses the first host's server certificate and CA. Tunnel clients have their own cap of three across all installs.